Background mode for computer use, in which Claude operates Mac apps in the background, reached users in two ways at its launch on September 2, 2026. People who already used computer use on macOS 15 or later were moved to Background mode. Other users turn it on themselves in the Claude Desktop app under Settings > General > Computer use. The feature launched in beta on Pro and Max plans.